**I heard Claude found tens of thousands of bugs in open-source code. Have most of them been fixed?**

Most had not been fixed as of December 5, 2026. By that date, Claude models had surfaced 60,727 candidate vulnerabilities in open-source software. Anthropic had reported 5,279 of those candidates to maintainers, and 1,424 had been patched. The large number counts candidates, so it should not be read as a count of confirmed bugs. Anthropic said that in Project Glasswing, progress was limited by how quickly vulnerabilities could be verified, disclosed, and patched. Michael Moore, Anthropic's Cybersecurity Lead, gave these figures in "Seven security projects for defenders to start now," published December 18, 2026.